A vendor of point-of-sale terminals for small shops needs a first draft of ticket groups for multi-stage sorting on the Claude API, and its developer would like a concrete layout to adapt.

A sample hierarchy for Claude ticket routing begins with a top-level classifier that picks one of three broad categories, each refined by its own sub-classifier. Technical Issues includes types such as Software Installation, Hardware Troubleshooting and Network Connectivity. Billing Questions divides into Invoice Clarification, Payment Processing and Refund Requests. General Inquiries includes types such as Product Information, Order Status and Partnership Opportunities. A shop owner writing that a terminal drops off the store's Wi-Fi would go to Technical Issues, then Network Connectivity. This design is aimed at 20+ intent categories. Since several classifiers can add latency, Anthropic recommends Haiku, the fastest model, such as `claude-haiku-5-5`.